**Pull request description: replay job for comparing Claude API effort levels**

*Purpose.* This adds a job that sweeps effort for our order-management agent on the Claude API. A sweep replays one sample of requests at several effort levels and records pass rate and mean cost for each. Our model exposes the effort parameter.

*What varies.* Each cell uses the same model and the same stored request bytes. The job changes one field and nothing else:

```json
{"output_config": {"effort": "low"}}
```

```json
{"output_config": {"effort": "medium"}}
```

*Which levels.* The level list was chosen against the `thinking` setting that production sends, not from the model's effort levels alone. Certain `thinking` settings get the top levels rejected with a 400, so only levels accepted in that combination are included.

*Run order.* Every level starts a fresh session, because switching top-level effort inside a session invalidates the prompt cache and would distort the comparison. The job finishes the full sample at one level, in a fixed order, before it moves on, so cache reads line up across levels.

*Tool safety.* Some sample requests call tools that cancel orders or edit customer records. Replaying them against production would change real state, and an effort measurement never justifies that. The cancel tool points at a scratch environment, and the record-editing tool is stubbed. One request uses a tool that we could neither redirect nor stub, so it is dropped: the sweep covers only the requests that are safe to replay, and the output report says so.

*For reviewers.* Please confirm that no field other than `output_config.effort` differs between cells.